Which of my slow tool calls are still running? The Claude Messages API will not tell you, so your application has to keep that list. Your code also runs the job, waits for it and sends the result when it is done. On its side, the API learns a call's state solely by reading the conversation, with no timeout measured and no connection held during the wait. This division of labor applies to async tools, the feature on select models such as Claude Sonnet 5.6 for answering a slow call now and finishing it later.